**Limits of the subagent output scan**

The subagent output scan, which Claude Code runs on each subagent's final report before Claude reads it, makes no judgment about whether content is malicious. It also leaves unchanged what an instruction inside a report can do. If a report leads Claude to make a tool call, that call still passes through the session's permission checks and sandboxing. The scan is not a substitute for restricting what a subagent can reach.